After creating a profile for a new member of her coworking app, Ingrid needs a link for enrolling that person. She considered assembling the address from strings in her Rust code, but she has no format to follow.

The Anthropic Rust SDK requests such a link from the API. The beta method `create_enrollment_url` sits directly on `client.beta().user_profiles()`, next to `create`, `retrieve`, `update`, `list` and `delete`. It takes a `UserProfileCreateEnrollmentUrlParams` value and sends `POST /v1/user_profiles/{user_profile_id}/enrollment_url`. Awaiting the call returns a `BetaUserProfileEnrollmentUrl`.

```rust
// params: UserProfileCreateEnrollmentUrlParams
// returns BetaUserProfileEnrollmentUrl
client.beta().user_profiles().create_enrollment_url(params).await
```

Because the endpoint includes `user_profile_id`, the request is made for one specific user profile. Ingrid's code should expect the dedicated URL type here, since this method does not return `BetaUserProfile`.